Loading a backup into self-hosted Claude Managed Agents on Docker Compose calls for a stack in which nothing but the database runs. Bring the stack down from whichever Compose directory started it most recently, which is the old release's directory if a redeploy failed:

```bash
docker compose down
```

Next, change to the old Compose directory, where the remaining restore work takes place, and bring up the `postgres` service:

```bash
docker compose up -d --wait postgres
```